Dividing by 100 turns a reported amount into dollars when an integration reads Claude spending from the legacy Usage and Cost API, because costs arrive as decimal strings of US cents. The figures span tokens, web search and code execution, broken down by service. Anyone hoping for hourly or per-minute spending will not get it, since `1d` is the only granularity on offer. The endpoint with this behavior is the Cost API, `/v1/organizations/cost_report`, available to Claude Console organizations. Anthropic points new integrations to the beta Usage and Cost Analytics API.